**`RecordingStatus` in the Zoom Meeting SDK for Windows**

`RecordingStatus` is the Zoom Meeting SDK enum that describes the state of a recording. The Windows local-recording guide in the partner-built Zoom plugin, part of Anthropic's knowledge-work-plugins repository, gives it five values. They indicate that recording started, that it stopped, that a disk full error occurred, that it paused, or that the SDK is connecting to the recording service.

```cpp
enum RecordingStatus {
    Recording_Start,       // Recording started
    Recording_Stop,        // Recording stopped
    Recording_DiskFull,    // Disk full error
    Recording_Pause,       // Recording paused
    Recording_Connecting   // Connecting to recording service
};
```